**Fetching links found by search or by an earlier fetch in Managed Agents**

Results from `web_search` and results from `web_fetch` itself can both supply URLs for a Managed Agents agent's `web_fetch` tool. Both count as permitted origins unless a filter has been set, and a null value in the response signals that default. To check it, read the agent object from the Claude API's beta `POST /v1/agents` endpoint (`anthropic-beta: managed-agents-2026-04-01`), open the `web_fetch` entry in the toolset's `configs`, and look at `url_sources.server_tool_results`.

```json
"server_tool_results": null
```